`parentSettingsBehavior` should be set to `"merge"` when an administrator creates a machine's first Claude Code managed settings (the administrator policy for Claude Code) for use with Claude Desktop on third-party (3P). It goes in alongside the key being deployed:

```json
{
  "parentSettingsBehavior": "merge"
}
```

Without `"merge"`, Claude Code by default ignores the managed policy values that Claude Desktop supplies, including the sandbox limits and the allowed MCP servers. A single unrelated key in the new settings is enough to cause this. Machines that already had managed settings keep `parentSettingsBehavior` unchanged.